"Launch a pilot," the second part of Anthropic's The Enterprise AI Transformation Guide for Life Sciences, is about choosing the right projects and learning from each one. It presents use cases that work best for pilot programs, among them scientific documentation, literature synthesis and protocol analysis. Readers also learn how to set success metrics before going live and how to design pilots that create cross-functional momentum.